**When Cowork exports the text of model replies**

Two conditions each cause Cowork, by default, to put model response text into its OpenTelemetry events. One is that user prompts are being captured, so an organization that captures prompts gets the responses as well. The other is that the content capture setting, which selects the content sent beyond metadata, includes the value `assistantResponses`. Where response capture is off, the `assistant_response` event shows `<REDACTED>` in its `response` attribute. Cowork monitoring is offered on Team and Enterprise plans.